When a Claude Enterprise rollout is in its first months, when a new group or surface (such as Cowork or Claude Code) comes online, or when the budget has no headroom, the organization's spending picture has not settled yet. In periods like these, the admin should move spend reviews from monthly to weekly or biweekly. A plateau in the number of changes needed is the signal that reviews can be spaced further apart again.